**`Sessions.Resources.Add` and its sibling methods**

`Sessions.Resources.Add` is the Go SDK call that attaches a resource to a session in Claude Managed Agents (beta); Python and TypeScript write it as `client.beta.sessions.resources.add`. Session resources have no `create` method. The remaining operations are `retrieve`, `update`, `list` and `delete` (in Go, `Get`, `Update`, `List` and `Delete`). An `archive` method is not available here.

```go
// Go
client.Beta.Sessions.Resources.Add
client.Beta.Sessions.Resources.Delete
```

```python
# Python
client.beta.sessions.resources.add
```